# Troubleshooting: a Claude Code command hook won't start on Windows

Command hooks run in exec form (spawned directly, no shell) when `args` is set, and in shell form when it is omitted.

**Symptom: eslint, npm or npx can't be spawned in exec form.**
On Windows, exec form needs `command` to resolve to a real executable such as a `.exe`. The `.cmd` and `.bat` shims that these tools install in `node_modules/.bin` aren't executables and need a shell. One fix is to call the underlying script through `node`, which works on every platform because `node.exe` is a real binary:

```json
{
  "type": "command",
  "command": "node",
  "args": ["${CLAUDE_PLUGIN_ROOT}/node_modules/eslint/bin/eslint.js"]
}
```

The other fix is to remove `args` and run the shim by name in shell form.

**Symptom: a warning is logged for `"command": "node script.js"` with `args`.**
No executable is called `node script.js`, so the spawn will fail. Keep only the executable name or path in `command` and move the other tokens into `args`. An absolute path with spaces, such as `C:\Program Files\nodejs\node.exe`, is valid and raises no warning.

**Symptom: the command runs in an unexpected shell.**
Shell form uses Git Bash on Windows and falls back to PowerShell when Git Bash isn't installed; macOS and Linux use `sh -c`. That shell handles tokenizing, variables, pipes, `&&`, redirects and globs. Choose explicitly by setting `shell` to `"bash"` or `"powershell"`. PowerShell hooks work without `CLAUDE_CODE_USE_POWERSHELL_TOOL`.

**Symptom: `shell` has no effect.**
The field is ignored when `args` is set.